**Q: The agent's run has already finished and now my user clicked "undo". How do I restore files after the stream is over?**

Resume the session and rewind from there. In the Claude Agent SDK, this needs the session ID and the checkpoint UUID (the user message UUID of a prompt that started a turn), both captured during the original run with file checkpointing on. Then:

1. Resume the session with an empty prompt, which serves to open the connection.
2. Enable checkpointing in the resumed session's options too, with `enable_file_checkpointing=True` in Python or `enableFileCheckpointing: true` in TypeScript.
3. Call `rewind_files()` (Python) or `rewindFiles()` (TypeScript) with the checkpoint UUID from inside the response loop.